The tool search tool on Claude Platform addresses context bloat, the problem of tool definitions filling the context window before Claude does any work. A typical multiserver setup with GitHub, Slack, Sentry, Grafana and Splunk can consume about 55k tokens in definitions alone. Tool search, available on Claude 4.5 and later models, typically reduces that amount by over 85 percent, because it loads only the 3–5 tools that Claude needs for a given request.